`client.beta.sessions.create()` starts a Claude Managed Agents (beta) session, and for repo work that ends in pull requests it receives both `vault_ids` and `resources`. The vault contains the GitHub MCP OAuth credential. The `github_repository` resource carries `authorization_token`, the repo clone token, which is a different credential from the MCP auth. This TypeScript example assumes an agent that declares the GitHub MCP server:

```ts
const session = await client.beta.sessions.create({
  agent: agent.id,
  environment_id: envId,
  vault_ids: [vaultId],
  resources: [
    {
      type: 'github_repository',
      url: 'https://github.com/owner/repo',
      authorization_token: process.env.GITHUB_TOKEN,
      checkout: { type: 'branch', name: 'main' },
    },
  ],
});
```